**Q: I have `DISABLE_TELEMETRY` set in my shell. Could that be why Claude Code won't start Code Mode? It mentions needing settings downloaded from Anthropic.**

Yes, that variable is a likely cause. `DISABLE_TELEMETRY` is one of the variables that turn off feature-flag fetching, and such a variable is what to look for when you see `it needs settings that Claude Code downloads from Anthropic`.

You have two ways to get Code Mode, the experimental feature where Claude writes JavaScript to make tool calls. One is to update Claude Code so that it meets Code Mode's telemetry settings requirement. The other is to stay on your current version and unset whichever variable turns off feature-flag fetching:

```bash
unset DISABLE_TELEMETRY
```

Start a new session after either change.